# How to pick the right `usage.iterations` entry for context window size

In the Claude beta Messages API, `usage.iterations` lists token usage one iteration at a time, and the `type` of each entry says what kind it is. These steps locate the entry from which context window size is calculated.

1. Read `iterations` from the usage object and allow for null.
2. Keep only entries whose `type` is `"message"`. These stand for model sampling iterations, such as the turns of a server-side tool use loop.
3. Take the last one. Context window size is calculated from the last `message` entry, and the whole run of `message` entries shows how tokens accumulated across a server-side tool use loop.

```python
def last_message_entry(usage):
    entries = usage["iterations"] or []
    messages = [e for e in entries if e["type"] == "message"]
    return messages[-1] if messages else None
```

The entry returned is a `BetaMessageIterationUsage`. It carries `input_tokens`, `output_tokens`, `cache_creation`, `model` (a `Model` or null), and the two counters `cache_creation_input_tokens` and `cache_read_input_tokens`, each of which defaults to 0.

Filtering by type matters because simply taking `entries[-1]` can land on a `compaction` entry. Compaction is the server-side request that summarizes a context being closed, and its entry counts the tokens of that summarizing operation. It says nothing direct about how large the compacted context was: closing a context of about 200k tokens can show up as only a few thousand tokens. For that reason a `compaction` entry must not be used to derive context window size, even when it sits at the end of the list.